**Where Claude Code plugin evals read cases and send results**

Cases are read from the folder set in the plugin manifest's `experimental.evals`, or from `evals` when that isn't set. For a different folder under the plugin, use `--eval-dir`. To capture the result document, use `--json`: alone it prints to stdout, and followed by a `.json` path it writes that file, which is why a target typed after it can be misread as the path. If the HTML report should stay local, add `--no-publish`. Each is an option of `claude plugin eval`, in v2.1.269 and up.